**Q: What does the "solo" part of the math-proof plugin actually do?**

The solo skill belongs to the math-proof plugin for Claude Code, published in Anthropic's anthropics/claude-plugins-official GitHub repository. It has Claude work on one hard mathematics problem itself, in the current session. There are no sub-agents and no rounds; the skill puts it as "just you, a notes file and, at the end, proof.md." Claude is instructed to reason in stages and record each settled step in the notes file, so that nothing already written is lost if a response is cut off. The run ends with a self-contained proof.md. The plugin's other skill, `/math-proof:siege`, is the multi-agent one, and the plugin's README calls solo the lighter of the two and suggests trying it first.